**Sample difficulty shapes the effort curve**

The effort curve, which relates quality and cost across Claude API `output_config.effort` settings, is flattest on easy tasks. A sweep built entirely from such tasks can therefore make higher effort look less valuable than it is for the real workload. Adding a case already known to be hard exercises the hard tail, the part of the workload where higher effort earns its cost.